**Questions a platform team asks before adopting the Compliance API**

*Do the Activity Feed and the content endpoints have the same reach?*
No. The Activity Feed of the Claude Compliance API surfaces administrative and resource events across the whole organization. The content endpoints return Claude Enterprise data only. They cover chats, files, projects, project attachments, and transcripts of local sessions (on users' machines) and remote sessions (in the cloud).

*Our backend calls the Claude API with an API key. Can we read its prompts here?*
Prompt text and model responses from API-key-authenticated Claude API workloads are not included, and neither are those from Claude Console. One exception exists: a flagged message that the Safety Cases API returns.

*Is all Claude Code usage visible?*
That depends on how it is authenticated and where it runs. Usage is excluded when it is authenticated with a Claude Console Developer API key, when it runs through any cloud platform, or when it runs in a Claude Code cloud session, meaning one hosted on cloud infrastructure instead of the user's machine. The remote session endpoints do return such a cloud session if it belongs to a project in the new projects experience, and only then.

*Does a local session record reveal everything on the laptop?*
It does not. On-device activity that is never sent to Anthropic stays outside the Compliance API. A local file that Claude did not read is an example.

*Can organization settings remove local sessions from coverage?*
Two can. Local sessions under zero data retention are not included. With HIPAA readiness enabled, the organization's local sessions from products other than Cowork and Claude Code are excluded as well.